"Retrieval Augmented Generation" (RAG) is a module in the Claude Academy course "Claude on Google Cloud". Its lessons cover text chunking strategies, text embeddings, the full RAG flow and how to implement it, BM25 lexical search, a multi-index RAG pipeline, reranking results and contextual retrieval. An introductory lesson opens the module and a quiz closes it.